**Decision guide: keep the default thinking behavior, or change it?**

Thinking is the Claude Platform feature that lets Claude reason before answering, on supported models such as `claude-opus-5-6`. Three questions settle whether to touch it.

**Which product makes the call?**

In Managed Agents, thinking is always on. Managed Agents chooses the thinking configuration, and an agent definition has no `thinking` field to fill in. In the Messages API, thinking is on by default and the `thinking` parameter is yours to set. Sending `thinking: {"type": "disabled"}` switches it off, but only on models that accept that value. Where thinking is off by default, setting `thinking` switches it on.

**Does the default already fit?**

Under the default, Claude thinks when a request calls for it, and the response omits the text of that thinking. Leave this alone when your app displays only answers and you are satisfied with both their quality and their cost.

**What is the actual complaint?**

| Situation | Choice |
|---|---|
| You want to see how Claude arrived at an answer | Adjust thinking |
| Hard questions come back with shallow answers | Adjust thinking |
| Routine requests cost you more reasoning than they need | Adjust thinking |
| Users cannot tell what is happening during long agent tasks | Adjust thinking |
| You want the same response, only written sooner | Use fast mode |
| Users see only answers, and quality and cost are fine | Keep the default |

The fast mode row is the one to check when speed is the concern. If the response itself is right and the only wish is to have it written more quickly, fast mode is the feature for that need, and the thinking settings can stay as they are.